**I keep hearing about something called Claude Motion. What does it actually do, and where does it fit in Claude?**

Claude Motion takes material you already have and animates it. Anthropic's Claude changelog lists four kinds of input: your own charts, text, shapes, and images. A chart you made or a picture you supply can become part of a moving piece instead of staying static.

As for where it sits, the changelog files Claude Motion under the Claude product and the Artifacts feature. The same entry says it is generally available on Team and Enterprise plans.